A total tax estimate made of two parts, self-employment (SE) tax plus a federal tax estimate, is built in this order:

```
Net profit    = gross revenue − expenses
SE tax        = net profit × 92.35% × 15.3%
Adjusted net  = net profit − ½ of SE tax
Fed. tax est. = adjusted net × bracket rate
Total         = SE tax + Fed. tax est.
```

The subtracted half is the deductible half of the SE tax. This sequence appears in the gotchas file of tax-season-organizer, a skill in Anthropic's small-business plugin, whose invented example uses 22% as the bracket rate.